Reviews produced by risk detection, the self-hosted Claude Managed Agents feature in which Claude Haiku 5.5 examines agent sessions for risky behavior, are stored in your database. They outlast the sessions that they describe: after you delete a session, its review stays in the database.